**SEP-2567 on undefined session boundaries**

SEP-2567, the Model Context Protocol (MCP) proposal created 2026-03-11 to remove protocol-level sessions, reported that the MCP spec of that time never said when a session begins or ends. The spec left the question open because the answer depended on the host application running the client. Deployed clients varied widely as a result, and few of them scoped a session to a single conversation.